The `vsql-extension-builder` workflow, part of the VillageSQL Skills plugin for building VillageSQL (MySQL) extensions with Claude, divides its work among five specialized personas: Product Strategist, Architect, Team Lead, CTO and End-User. Each persona owns distinct phases with strict quality gates. The plugin's marketplace listing says that before delivery, every extension passes feasibility analysis, incremental implementation with parallel code review, a CTO quality audit and live user acceptance testing.